"Claude Opus 5.5" and "Claude Opus 4.x" are the two model groups in Anthropic's example default response from the Rate Limits API workspace endpoint, and the example workspace gives them matching overrides. Each group sets `requests_per_minute` to 1000 against an `org_limit` of 4000, and `input_tokens_per_minute` to 500000 against an `org_limit` of 10000000. A third limiter, `output_tokens_per_minute`, is listed for neither group, which means that the workspace takes the organization's value for it. These numbers are sample values.